The owner of a handmade-candle shop rewords her product-description assistant's instructions most weeks. Her developer handles this by building the assistant from scratch at the start of every run, reasoning that the latest wording is then always in use.

Claude Managed Agents is designed around a different lifecycle: "create once, run many, update in place". An agent, the object holding model, system prompt and tools, is a persistent, versioned resource and not a per-run parameter. Creating a fresh one on every run defeats the versioning model, since each run gets an unrelated object instead of reusing the same agent.

The shop needs three separate moments. `agents.create()` runs once, and its ID is stored. `sessions.create()` runs for every batch of descriptions and references that ID. When the wording changes, the developer updates the existing agent's `system` field instead of creating another agent.